Java developers who want a tool's output cached while using the Claude SDK's beta tool runner cannot currently mark the enclosing `tool_result` block, the wrapper that delivers the output to Claude. The `cache_control` marker has to go on the text block inside it. That means giving up the plain-string form, `ofString()`, and constructing the returned `BetaToolResultBlockParam.Content` through `ofBlocks()`, with `cacheControl` set on the text block's builder.